**Which credential types can I actually manage from the Claude Tag API? A colleague set up an OAuth authorization-code connection and I can't edit it from code.**

Four types are manageable: `bearer`, `basic`, `gcp_service_account_key` and `oauth2_jwt_bearer`. Those are the ones that the Claude Tag API (beta, Claude Enterprise organizations only) can add to a Bundle. A credential whose `auth.type` is anything else is read-only to the API, and `oauth2_authorization_code`, your colleague's type, is one example. `aws_sigv4` is another.

You can still fetch it and see `read_only` set to `true`, but an update or delete returns `400` with `credential_read_only`, so make changes in claude.ai. A supported type can also be read-only for other reasons, such as a setting that the API lacks.